**Finding the role IDs listed on an RBAC Group**

To see which RBAC role IDs a group lists, a Claude Enterprise organization can retrieve the group with the Claude API's Get RBAC Group call, `GET /v1/organizations/rbac_groups/{rbac_group_id}`, and read the array of strings in the reply. In the sample reply that array is `["rbac_role_016J8xVtKpDq3Wy9ZmN2hR4s"]`, where the `rbac_role_` prefix differs from the `rbac_group_` prefix on the group's own ID. The field holding the array is `role_ids`. No organization outside Claude Enterprise has the RBAC Groups API.